**Adding a memory, or seeing what a store holds**

To put a new memory into a Claude Managed Agents memory store, a client sends `POST` to `/v1/memory_stores/{memory_store_id}/memories`. To see the memories already in that store, it sends `GET` to that identical path. Neither request carries a memory ID in its path, only the ID of the store. In the beta Memories API, the first call is Create a Memory and the second is List Memories.